**What happens in an unattended Claude Code run if Claude wants to ask me a question, or an MCP server asks for input? I'm using `--permission-prompts none`.**

Claude Code handles both cases without going to your permission host (a `canUseTool` callback in an Agent SDK app, or an MCP tool passed with `--permission-prompt-tool`).

For Claude's own questions, tools that need an answer, such as `AskUserQuestion`, are removed from the run when `--permission-prompts none` is set. For MCP servers, an elicitation request gets cancelled, unless you have an `Elicitation` hook that answers it. If a server in your job depends on getting a reply, that hook is the way to supply one while keeping the flag on.